Newly approved to offer customer-controlled storage for Claude on Amazon Bedrock, a car-rental chatbot vendor wants its AWS account configured so that a later decision at the AWS Organization level can't change it. As an Enterprise Frontier Safeguards (EFS) platform, it uses one command three times, changing `--program-identifier` and `--opt-in`:

```bash
aws bedrock put-trusted-access-program-account-enrollment \
  --program-identifier anthropic-efs \
  --opt-in disabled \
  --region us-east-1

aws bedrock put-trusted-access-program-account-enrollment \
  --program-identifier anthropic-edc \
  --opt-in disabled \
  --region us-east-1

aws bedrock put-trusted-access-program-account-enrollment \
  --program-identifier anthropic-efs-platform \
  --opt-in enabled \
  --region us-east-1
```

The first two calls turn off EFS and Enterprise Data Controls, so the account doesn't inherit them if its AWS Organization enrolls. The third enrolls the account in the platform program. Turning off those two programs could end the account's zero data retention too, so the vendor shouldn't run this in an account that has zero data retention or that has EFS for its own traffic.